**Q: I was about to write a startup check that the Zoom MCP server returns a fixed number of tools. My gut says that's a bad idea and I should ask the server what it has instead. Is my gut right?**

Yes. The zoom-mcp skill in the Zoom plugin for Claude says it directly: "Do not hardcode tool counts in client logic."

The skill points clients to the `tools/list` response of the Model Context Protocol (MCP) as the current source of truth. That response is where a client should learn the tool names, their descriptions, their parameter schemas, and which tools have been newly added or removed. Build your client around what `tools/list` returns from the Zoom MCP server, and drop the fixed count.